**From a new Claude Code environment to a running test**

Creating a self-hosted environment (Team and Enterprise, public beta) returns an ID and a secret, and three preparations on the CI host come before the test script. The script must be able to read Claude's replies, so install the capture Stop hook and export its output directory as `E2E_REPLY_DIR`. Next, launch a runner with the secret in `SELF_HOSTED_RUNNER_ENVIRONMENT_SECRET`, adding `--lock-to-account <email>` for the account that `claude -p` uses. Finally, point the script at the environment by exporting the ID under the name `CLAUDE_TEST_ENVIRONMENT_ID`.

```bash
export CLAUDE_TEST_ENVIRONMENT_ID="$ENVIRONMENT_ID"
```